# Decision guide: handling EFS end customers whose situation differs or changes

Platforms offering Enterprise Frontier Safeguards (EFS) on Amazon Bedrock normally create one user profile and one Bedrock project per end customer. The profile identifies the customer to Anthropic, and EFS keeps the project's retained prompts and responses in customer-controlled storage. The following questions cover the exceptions.

**Does the customer already have a user profile that they are keeping?** Don't create another. Mark the existing one as eligible.

**Does the customer buy API access from you?** Their profile's access type should be `passthrough`.

**Does the customer serve Claude to customers of their own?** Use two user profiles, because EFS applies only to their internal use.

**Does the customer need a different profile?** Profiles are meant to stay fixed. When a change is unavoidable, limit it to one in any 30-day period. Since a linked project can't be moved to another profile, run onboarding again with a new profile and a new project. The new project needs its own enrollment, which is what turns EFS on for it:

```bash
aws bedrock put-trusted-access-program-project-enrollment \
  --program-identifier anthropic-efs \
  --project-identifier "$PROJECT_ID" \
  --opt-in enabled \
  --region us-east-1
```

**Is the customer leaving EFS, or did they lose approval?** Take two steps in order:

1. Change their requests so that they name no project.
2. Run the enrollment command above with `--opt-in disabled`.

The order matters because, after the second step, a request that still carries the project can be rejected with a 400 error. Without EFS, the customer's retained requests are stored and reviewed by Amazon.